**Get Bundle Repositories reports current GitHub names**

Every entry that Get Bundle Repositories returns carries the name that GitHub uses at the moment of the request. If a Claude Tag Bundle grants `acme/web` and someone renames that repository to `acme/storefront`, the next read shows `acme/storefront`. Renaming the GitHub organization changes its entries in the same way. This holds for the write access list, `repositories`, and for the read-only list, `read_only_repositories`. The request is part of the beta Claude Tag API, which is available only to Claude Enterprise organizations.